`disableBypassPermissionsMode` is a Claude Desktop setting for third-party (3P) deployments that removes bypass permissions mode. It covers two surfaces: Code sessions and Cowork tasks. With that mode removed, Claude always follows the configured permission policy. The setting was added in Claude Desktop v1.46388.1, which was released on 2026-09-04.